`ANTHROPIC_BEDROCK_REGION` is the environment variable that gives the `ant` CLI its AWS region when it calls Claude on Amazon Bedrock (`bedrock-runtime`). In the command below it is set to `us-west-2`. The `global.` prefix on the `--model` value selects Bedrock's global endpoint, which routes dynamically for maximum availability, while `--max-tokens` and `--message` fill in the rest of the request.

```bash
ANTHROPIC_BEDROCK_REGION=us-west-2 ant messages create \
  --model global.anthropic.claude-opus-5-6 \
  --max-tokens 1024 \
  --message '{role: user, content: "Hello, world"}'
```